**Why a row reads `(unnamed session)`**

A Claude Code session listing with `(unnamed session)` rows, no working directories and a closing note about withheld details comes from a session that is connected to Remote Control. In that state, names of local sessions stay hidden unless Claude Code can attribute them to a person, and directories are hidden for every local session. The closing note appears whenever the output has something in it. Claude's own view when searching for a message target is unaffected, because the trimming applies only to what `/list-agents` prints.